**Q: We use Claude Models on Google Cloud (Anthropic managed). A coworker said Claude Code 2.1.352 brought fast mode there but left out Claude Desktop. True?**

Your coworker has it right. Claude Code 2.1.352 added fast mode, the `/fast` command, on Claude Models on Google Cloud (Anthropic managed), with Claude Desktop as the stated exception. In that release, the models covered were Opus 5.5 and the newest Fable.

One more behavior is worth knowing: if fast mode is refused, Claude Code falls back to standard speed. So turning on `/fast` on this provider doesn't guarantee the faster speed, because a refusal leaves you running at the standard one.